A filter in an architecture studio's admin tool, meant to show only in-house instruction bundles, suddenly shows nothing. A column with folder names has gone blank too. Both broke when the team removed a beta header from its Claude API calls.

The bundles are Agent Skills, and the Skills API returns different shapes without the optional `skills-2025-10-02` header. `source` was a string, `"custom"` or `"anthropic"`. It is now an object, and the example catalog value is `"anthropic_example"`:

```json
{"type": "custom"}
```

The filter should read `source.type`. Version objects no longer carry `directory`. Under the beta that field always equals the Skill `name`, so the column can display the name.

Type references change as well. The beta has `CreateSkillResponse`, `GetSkillResponse` and one type per operation, while the header-free API uses `Skill`, `SkillVersion`, `DeletedSkill` and `DeletedSkillVersion`.